Which next step belongs on the project board? A developer at a music-rights agency has Anthropic's approval, earned through a link from the vendor of its Claude-based contract summarizer. One colleague says there are terms to accept, and another says there are none.

Each colleague is describing a different path, and the choice depends on what the agency needs.

The data retention exemption lets Covered Models, the models that require data retention, run under the vendor's Legacy zero data retention (Legacy ZDR). It involves accepting no terms. The agency tells the vendor that it's approved, and the exemption applies once the vendor moves its requests.

Enterprise Frontier Safeguards (EFS), a beta program, does involve terms. In Anthropic's Verification Portal, the agency confirms the program requirements and accepts the terms, a step that it can't undo itself. The vendor must also support EFS.